`claude_artifact_access_failed` (object `ClaudeArtifactAccessFailed`) is a compliance activity type returned by the Claude API endpoint `GET /v1/compliance/activities`. It records that an attempt to access a Claude artifact failed. Three optional, nullable strings describe the attempt. `claude_artifact_id` is the artifact's identifier, when known. `claude_artifact_version_id` is the version the user tried to access, also when known. `reason` explains why access was denied, provided that a reason was recorded.